**Q: I've been writing Python for years and only care about multi-agent setups. Can I jump to the last notebooks in the Claude Cookbook's Agent SDK series?**

The series is built to be followed in order. Every notebook in the Claude Cookbook's Agent SDK series builds on the one before it and adds new concepts and capabilities, so the later multi-agent notebooks rest on what the earlier ones introduced. Begin with the first recipe, the one-liner research agent, and work forward from there. The series consists of Python notebooks that move from that simple research agent up to sophisticated multi-agent systems, so going in sequence does lead to the topic you care about.